The `business-profile` skill in the Supermetrics Ads & Marketing Analytics plugin, listed in the Claude marketplace, saves a team's marketing targets and context so they can be reused. It holds target CPA (cost per acquisition), ROAS (return on ad spend) and CPL (cost per lead), along with monthly budgets, business type, KPIs (key performance indicators), fiscal calendar, naming conventions, brand rules and what the listing calls "known context".